Recount, dismiss and queue are three of the five jobs in `review.yml`, the GitHub Actions workflow for the pull request review crew in anthropics/claude-quickstarts. The recount job runs on each review and on each edit of the pull request; in enforce mode it counts approvals again, and otherwise it does nothing. The dismiss job runs on a comment that starts with `/crew dismiss`. The queue job runs in a merge queue.